**I turned on Claude Science in Claude and none of my old projects are there. I assumed they synced with my account. Are they lost?**

They aren't lost, and they don't come over automatically. Projects that you made in the standalone Claude Science desktop app, which has now closed, stay on whichever computer or server you ran the app on. Turning on Claude Science (beta) inside Claude doesn't bring them in.

A project shows up in Claude only after you add it yourself, which you do at claude.ai/move-claude-science. Until you complete that step, an empty list in Claude is expected, and the projects remain on the machine where you used the app.